**Management wants a single benchmark covering everything our Claude-powered product does. How do I structure that?**

Don't build it as one eval. Keep each eval to a single flow, meaning one use-case or feature. An app can easily contain ten things worth measuring, and they don't share a test design: the inputs and grading that suit a classifier are different from those for a summarizer, and an agent loop needs its own again.

Ask which feature needs a number first and pin that one down. Collect inputs and choose grading for that flow alone. When another feature needs measuring, it gets a separate eval with its own inputs and grading.